**Sales enablement card: when to bring up Enterprise Frontier Safeguards with a prospect**

Enterprise Frontier Safeguards (EFS) is something a company that builds Claude into its product can offer to its own customers once Anthropic has approved it to do so. With EFS, eligible customers use supported models while their safety data sits in a bucket held by the company or by the customer.

**Signals that EFS fits the prospect**

- They ask for a Claude model that requires 30-day data retention.
- They want a say in who holds their safety data.
- They want your team or their own, not Anthropic's, to review what safety monitoring finds.

**Signals that point elsewhere**

- The request is about your own team's work with Claude, not a customer's traffic. The route for that is getting EFS for your internal organization.
- Your company accepted only the zero data retention (ZDR) terms and never the EFS terms. In that case the User profiles guide applies instead.

**What to say about status**

Offering EFS to customers is in beta, and a prospect should hear that plainly. The beta label applies on all five platforms where it runs: the Claude API, Claude Platform on AWS, Amazon Bedrock (bedrock-runtime), Claude Models on Google Cloud (Anthropic managed) and Claude Models on Google Cloud (Google managed). Its availability rests on your company's agreement with Anthropic, for example the Commercial Terms of Service and the Service Specific Terms.

**What not to promise**

Avoid saying that any customer can have EFS with any model. The offer covers eligible customers and supported models only.